**A tour of the connector submission portal: the first three steps**

Remote MCP servers enter the Claude Connectors Directory through the developer portal at claude.ai/directory/manage. After choosing **MCP connector**, the author works through ten steps in this order: Connection, Tools, Listing, Use cases, Company, Authentication, Data handling, Test & launch, Compliance, and Review and submit. The portal saves progress in the browser automatically on each move between steps, so going back to an earlier step within the same browser session loses nothing.

Connection comes first. The author either pastes the server's `https://` URL or picks a custom connector already added to Claude. Servers whose users connect at different addresses need **Users connect to different URLs**, followed by **Multiple URLs** or **URL pattern**. Either choice means the listing can't be published until it carries the **Verified** label.

Tools follows, and it fills itself in: the tools, prompts and resources sync from the connected server and appear in read-only and write groups, based on what their annotations declare. Anything flagged for a missing title or annotation must be corrected on the server before submitting.

Listing holds the public-facing content:

| Field | Limit |
|---|---|
| Server name | up to 100 characters |
| One-liner | up to 200 characters |
| Description | up to 2,000 characters |
| Categories | one to five |

This step also collects the documentation URL, privacy policy URL, support contact, icon, and the URL slug for the listing page. That slug deserves a second look, because it becomes permanent once the listing is published.